Web search in a third-party (3P) Claude Desktop deployment can be routed through a tool on one of the organization's managed MCP servers, as long as that tool accepts the text in `query`. The administrator names the tool in the server's `managedMcpServers` entry under `replacesBuiltinTools.WebSearch`, a field that came with v20.24353.0 on 2027-01-05. Devices on earlier versions should keep `WebSearch` in `disabledBuiltinTools` if it is listed there, since without that entry their searches would go to the organization's provider.